**Newcomer here. My agent is `paused` on our self-hosted Claude Managed Agents server and the session history is quiet. Does that mean no tools are being used, so I can leave my app running?**

A quiet history isn't enough, and the app should be stopped. Your application is what runs custom tools, and it can start a custom tool call even at `paused`.

Other activity can also continue after a pause. MCP tool listings can retry, and web searches and web fetches can run without showing up in the session history at all. To learn what really ran, check each tool's own records rather than the history.